**Verification steps as they appear in the compliance feed**

Linking an account to the organization in the Verification Portal shows up in the Claude Compliance API activity feed as `verification_portal_account_linked`, and undoing that link shows up as `verification_portal_account_unlinked`. An organization's application to a verification program is named `verification_program_application_created`. Submitting evidence for the organization's verification is named `verification_evidence_submitted`. To pull these entries, call `GET /v1/compliance/activities` and filter on the type names.

```
GET /v1/compliance/activities?activity_types[]=verification_portal_account_linked&activity_types[]=verification_portal_account_unlinked
```